The last-paragraph check is part of a system reminder for autonomous Claude Fable 5 runs. It targets early stopping, the rare case deep into a long session where the model ends a turn on stated intent or an unneeded question. The model inspects its own closing text before it stops:

```text
Before ending your turn, check your last paragraph. If it is a plan, an analysis, a question, a list of next steps, or a promise about work you have not done ("I'll…", "let me know when…"), do that work now with tool calls. End your turn only when the task is complete or you are blocked on input only the user can provide.
```